A financial institution implementing Claude in Bedrock may be building a simple proof of concept, an enterprise-wide AI ecosystem, or something between the two. Deployment blueprints that scale across that range come as a choice of several architecture patterns, each one built for particular organizational needs and a particular maturity level. Anthropic calls these patterns proven and sets them out in "Architecture patterns and agentic system design", which is Chapter 05 of its financial services guide to building autonomous AI agents.